`grant_types_supported` and `authorization_grant_profiles_supported` are the authorization server metadata fields to update for Claude Managed Agents workload authorization grants (beta, by request), the short-lived JWTs that identify agents. Add the JWT bearer grant type to the first. The second is optional, and its value advertises support for the grants.

```json
{
  "grant_types_supported": ["urn:ietf:params:oauth:grant-type:jwt-bearer"],
  "authorization_grant_profiles_supported": ["urn:ietf:params:oauth:grant-profile:wag"]
}
```